`Sign-in was denied in the browser.` in the developer's terminal, together with "Sign-in could not be completed" on `/oauth/callback`, means the Claude apps gateway refused the sign-in during the callback from the identity provider. The reason follows `token exchange failed` in the gateway log and is also in the `session.mint` audit event. When it reads `user is not a member of an allowed group`, add the developer to a group listed in `oidc.allowed_groups`. Other reasons have their own fixes.